`plugin_name_taken` is a `409` error code from the Plugins API for Claude Enterprise organizations. It says that the marketplace already holds the name of the plugin being uploaded. The error's `details.plugin_id` points to the plugin holding that name, which another person might have made. Get that plugin and read `created_by` to find out who; the field is `null` when no creator is recorded. Upload versions to it only if it is the plugin you intended to update. In any other case, including when `plugin_id` is absent, upload under a different name.